The Claude for Open Source Program, Anthropic's offer of 6 free months of Claude Max 20x, names five categories of people who should apply: maintainers and library authors, core contributors, active contributors, community builders, and maintainers of critical infrastructure. The list is not closed. Anthropic tells anyone who doesn't quite fit, but who maintains something the ecosystem quietly depends on, to apply anyway and describe the project.